**Q: Two of our developers use Claude Code through gateways, and their requests carry different model IDs and beta headers. Why would the same tool behave differently?**

They are probably connecting in different ways. The connection method determines which model IDs, `anthropic-beta` values, and request fields Claude Code sends, as well as which defaults it applies. A gateway sees one of three client behaviors:

* **Amazon Bedrock or Google Cloud's Agent Platform format**, where Claude Code follows that provider's conventions
* **Anthropic Messages format**, where Claude Code treats the gateway as the Claude API
* **Claude apps gateway sign-in**, where the developer signs in to Anthropic's self-hosted gateway

Check which of these each developer uses. Microsoft Foundry and Claude Platform on AWS sit outside this comparison, because Claude Code reaches them through their own variables.